**I'm new to administering Claude Enterprise. Anthropic issued us a grant, so how does it actually reach our people?**

It reaches them through a custom role. A grant (also called a program) is what Anthropic issues to your organization after approving it for a verification program such as the Cyber Verification Program. On Claude Enterprise plans, the chain has two links: you add the grant to a role, and you assign that role to groups of members. The members of those groups get access, provided their role type on the Members page is "Custom."

For some programs, Anthropic creates the role for you, so you only assign groups to it. Roles are managed under Organization settings > Roles.